A newly hired advisor sees balances and positions for a client without trouble, but every figure about gains and purchase cost fails to load. He asks whether they could be estimated from trade history.

The Schwab read rules in Anthropic's Claude for Financial Advisors plugin describe this case. Schwab's unrealized gain, tax lot, realized gain and cost-basis preference tools can return `401 Unauthorized` while every other tool answers. That happens when the advisor's login isn't entitled to cost-basis data.

The rules tell Claude to treat it as the tool's error and quote it. Claude marks the gain, lot, holding-period and cost-basis fields as not available. The estimate he suggests is ruled out: Claude must never work out a gain, a cost or a holding period from transactions or positions instead.